**Three practical tools for a scientist using Claude**

Explaining your research to Claude again and again is solved by a workspace in which Claude already knows it. Keeping up with the literature is handled by an agent that looks for new papers in your field and delivers a weekly report. Judging whether a newly released model does your work better calls for a benchmark of five tasks. You build all three in Claude Academy's AI Fluency for Scientists course, which is in beta.